**Q: Logs show our model almost never escalates through Claude's advisor tool. What's the troubleshooting checklist?**

Two fixes apply when the executor, the model running the loop, seldom calls the advisor tool (beta).

First, add a system prompt that asks for consultations, then measure the consult rate again. Anthropic suggests prompts for coding and agent tasks, but they come with no guarantee: on 20 SWE-bench Pro problems, the suggested prompt made no clear difference for Claude Sonnet 5.5. That is why the second measurement matters.

Second, check whether the drop followed a change in effort. If the consult rate collapsed after you lowered the executor's effort, restore the earlier setting.